# Use a full model name for Code Mode

An alias such as `sonnet` resolves to an older model on some providers, which can keep Claude Code's experimental Code Mode from starting. Code Mode is the feature in which Claude writes JavaScript that makes its tool calls. Naming the model in full avoids the problem, as in `--model claude-opus-5-5`, provided that the model is supported and available to your account. Microsoft Foundry users give the name of their own deployment of such a model. The matching reason text is `it only works with Opus 5.5, Sonnet 5.5 and later models`.